**Q: Five minutes seems tiny. Will a 30-minute chat with Claude keep losing its prompt cache and paying to rebuild it?**

Not if the turns keep coming. Five minutes is the default lifetime of a prompt cache entry on Claude Platform, but each use of the cached content refreshes the entry at no additional cost. A 30-minute conversation whose requests start a couple of minutes apart and reuse the cached prefix keeps refreshing it.

What matters is the gap between uses. If your requests are spaced so that 5 minutes is too short, a 1-hour cache duration is available at additional cost: 1-hour cache writes are priced at 2 times the base input price, compared with 1.25 times for 5-minute writes.